**Q: One of our MCP servers has a long list of tools, and I suspect our admins blocked a few. How do I tell which ones in Claude Code?**

Open the tool list in `/mcp`, the Claude Code command for viewing MCP servers and their tools, and look for the warning icon. Claude Code 2.1.283, released September 25, 2026, began marking tools that your organization blocked with that icon. The same release made the list easier to browse for servers with many tools: it showed more tools at once, and it scrolled with the page keys and the mouse. If you see no icons and expected some, check with `claude --version` that you are on 2.1.283 or newer.